**Limiting where Vercel is available in Claude Tag**

Suppose an admin wants Claude to use Vercel in only some channels. The time to look into where a new connector applies is before saving, not afterward. Saving puts the connector into effect across all workspaces and channels at once when it is the first credential for that service added through the **Claude's connectors** tab in the Claude Tag settings.